**`@Claude what can you access from this channel?`**

This message is the basic check that Claude Tag, Claude working in Slack, is running in a channel. Send it from the Slack message box in any channel Claude has been added to:

```text
@Claude what can you access from this channel?
```

Getting a reply confirms that Claude is running there. The content of the reply tells you what Claude can reach from that channel.